**Q: Can I keep my Claude Code environment variables in a config file instead of my shell profile? What does that look like?**

Yes. Add them under the `env` key of a Claude Code `settings.json` file, and create the file if it doesn't exist yet. This example goes in `~/.claude/settings.json`, the file that applies to you in every project:

```json
{
  "env": {
    "API_TIMEOUT_MS": "1200000",
    "BASH_DEFAULT_TIMEOUT_MS": "300000"
  }
}
```

Each entry pairs a variable name with its value, written here as a quoted string. Claude Code reads these entries directly from the file, so they take effect on every run regardless of how `claude` was launched.